A people-operations analyst only cares about caps on individual employees. Her current script downloads every spending cap in the company's Claude Enterprise organization and discards most rows afterward.

The Claude API's List Spend Limits endpoint (`GET /v1/organizations/spend_limits`, in beta) can do that filtering. Its optional `scope_type[]` query parameter returns only limits with the given scope types, a scope type being the kind of thing a limit applies to. The values are `organization`, `organization_service`, `rbac_group`, `seat_tier`, `usage_tier`, `user` and `workspace`, with at most 100 items. Omitting the parameter returns all limits.

```bash
curl -G https://api.anthropic.com/v1/organizations/spend_limits \
    -d 'scope_type[]=user' \
    -H 'anthropic-version: 2026-10-21' \
    -H 'anthropic-beta: spend-limit-reads-2026-09-26' \
    -H "Authorization: Bearer $ANTHROPIC_API_KEY"
```

Asking for a scope type that doesn't apply to the organization gets a 400 error, so she should request only types that fit hers.